**Worked example: declaring a credential vault in Terraform**

Suppose a team runs Claude Managed Agents and wants a vault, a place that stores credentials for agents to use during sessions, defined as code. The Anthropic Terraform provider (`anthropics/anthropic`, currently in public beta) offers the `anthropic_beta_vault` resource for this. The provider's documentation gives the following sample block:

```terraform
resource "anthropic_beta_vault" "example_beta_vault" {
  display_name = "Example vault"
  metadata     = { environment = "production" }
}
```

The label `example_beta_vault`, the name `"Example vault"` and the pair `environment = "production"` are sample values, and the team would substitute its own.

Start with the first argument. `display_name` is the only one the resource requires. It takes a String of 1-255 characters meant for people to read, and "Example vault" fits well inside that range. An empty name would fall below the minimum of one character.

The second argument, `metadata`, could be removed and the block would still have everything it requires. Its job is to attach arbitrary key-value pairs to the vault, written as a map whose values are strings. Three limits apply to it. The map may hold at most 16 pairs, each key may run to 64 characters, and each value may run to 512 characters. Checked against those limits, the sample uses one pair of the 16, its key `environment` has 11 characters, and its value `production` has 10. The team could add up to 15 more pairs.